Adaeze, a legal operations manager, hears two complaints. Litigators cannot check long testimony against the rest of a file, and contract lawyers lose track of what changed between drafts. She wants examples of legal teams using Claude on documents of this length.

Anthropic's announcement of generally available 1M context for Claude Opus 4.6 and Claude Sonnet 4.6 quoted two. Eve said it "defaults to 1M context because plaintiff attorneys' hardest problems demand it," citing cross-referencing a 400-page deposition transcript and surfacing key connections across an entire case file. Another customer said an in-house lawyer can bring five turns of a 100-page partnership agreement into one session and see the full arc of a negotiation, without toggling between versions or losing track of what changed three rounds ago. Both customers credited the larger window for these uses.